**Q: My understanding is that forward multiples aren't optional on the S&P Global skill's equity research tear sheet if the data exists. Is that right?**

Yes. In the Valuation Snapshot of the Equity Research Tear Sheet, the S&P Global tear-sheet skill (anthropics/financial-services) states: "Forward multiples are mandatory when available from the tools." The reason it gives is that analysts value companies on forward earnings, so it regards showing only trailing multiples when forward data exists as a significant gap.

The requirement depends on the data tools actually returning those figures. If forward multiples aren't available, Claude is told to show trailing multiples only and add the note "Fwd estimates N/A."